**Writing the plan for an automated tuning loop on our Claude app. The objective field says "eval score". Enough?**

Not if you care about the bill. An optimizer optimizes exactly what is registered, and in one measured search a quality-only climb raised cost per deliverable by 75%.

For a goal of lower cost subject to quality, the objective is the three adoption gates, registered before round 1 and written into the plan sign-off:

- **Quality band:** the held-out score stays within a named band of the incumbent.
- **Cost margin:** the candidate is strictly cheaper beyond a registered margin, at the stated pricing basis.
- **Mechanism:** the predicted cause shows up in the measurements, such as fewer tool calls for an edit meant to remove duplicate lookups.

A change is adopted only if all three pass.